# Comparison: the first-party Claude API and Claude in Microsoft Foundry under Anthropic's BAA

Developers who need API access under Anthropic's Business Associate Agreement (BAA) can use the first-party Claude API or the Claude API through Microsoft Foundry. The conditions and available features differ.

**First-party API.** To use it with protected health information (PHI), the organization's Primary Owner signs a BAA and then contacts the organization's Anthropic contact or the Sales team to have it turned on. On the resulting HIPAA-ready API organization, the Messages API is an Eligible Service. So are the Compliance API, Org Management API, Models API, Token Counting API and Computer Use, provided that the BAA version was accepted after 4/1/26.

**Microsoft Foundry.** The Claude API there is eligible once the HIPAA configuration is enabled. Hosting makes no difference, since Anthropic-hosted and Microsoft-hosted are both included. The feature set is narrower: the Compliance API is one example of a feature that Foundry does not offer. A team whose plans rely on the Compliance API should weigh that before choosing Foundry.

**Claude Code follows its own rules.** API eligibility does not carry over to Claude Code. With a Claude Console API key, Claude Code is eligible only when zero data retention (ZDR) is enabled, and ZDR is limited to qualified accounts. Through Microsoft Foundry, Claude Code is available but not covered.